Inference hooks are the feature to choose when a Claude Enterprise organization wants to stop a request before it reaches the model. They route governed prompts (those behind a user's conversation or session) through an AI security server, an HTTPS service the organization or its vendor operates, and a denied request goes no further. The Compliance API is the feature to choose for auditing what occurred afterward, because it retrieves activity, chats, files, projects, session transcripts, and users for audit and export.